Anthropic's Claude for Healthcare plugin is installed in Claude Code with two commands:

```
/plugin marketplace add anthropics/healthcare
/plugin install healthcare@healthcare
```

In the second command, the form is plugin-name @ marketplace-name. A user who was given a tarball or repo path points the first command at that folder instead, supplying the absolute path of the folder that contains `.claude-plugin`:

```
/plugin marketplace add /absolute/path/to/folder-containing-.claude-plugin
```